**Which IAM role do I ask our cloud admin for? I need to call the Claude usage report endpoint on Claude Models on Google Cloud (Anthropic managed), and I already have an Admin API key.**

Ask for `roles/claude.admin`. Among the predefined IAM roles, it is the only one that allows this call.

Your Admin API key isn't the credential for this platform. The usage endpoint of the legacy Usage and Cost API is authenticated there with Google Cloud credentials instead, and you send the request through the organization-level base URL. Keep in mind that usage is the only endpoint of this API offered on that platform. For cost, turn to the Usage and Cost Analytics API (beta) or the Claude Console's **Cost** page.